"Will it handle the places where we ship?" asks the operations manager of a furniture maker with customers in Denmark, Italy and Czechia. She wants to ask Claude about national law in each market, and EU law alone would leave part of her question open.

VeriActa, a legal plugin in the Claude marketplace, includes a component named veriacta that answers questions about the law of European countries and of the EU. According to the plugin's listing, the countries covered "today" include Poland, Spain, Germany, Denmark, the Netherlands, Ireland, Finland, France, Sweden, Italy, Czechia, Estonia and Slovakia.

All three of her markets are among those named, alongside EU law. Because the word "today" ties the list to the time of the listing, she can check any further market against the page at claude.com/marketplace/plugins/veriacta.